Lucan, a freelance web developer on the Pro plan, is sorting out an old memory with a colleague. He recalls paying extra to use Opus 4.5 in Claude Code, while she insists it came with the subscription. Both are right, about different versions.

Claude Code 2.0.51 added Opus 4.5, and in that release Pro users could purchase extra usage for access to it. The same version updated usage limits for Claude Code users, to give them room to try out the new model. It also introduced Claude Code for Desktop, available at https://claude.com/download.

The arrangement changed with Claude Code 2.0.58, which gave Pro users access to Opus 4.5 as part of their subscription. Lucan is remembering 2.0.51, and his colleague is remembering 2.0.58.